**The three parties in MCP authorization discovery**

The example authorization discovery flow in the Model Context Protocol (MCP) specification, version 2026-07-28, has three participants. The MCP client sends requests and works out where to get a token. The MCP server plays the OAuth role of resource server: it is the protected resource that the client wants to reach. The authorization server is a separate party that issues access tokens. During the flow the client talks to both servers, fetching resource metadata from the MCP server and obtaining its token from the authorization server.